A review rhythm is a regular check on the Claude Cowork plugins an organization shares, and quarterly is a reasonable starting point. Each review looks at three things: what is installed, what is actually getting used, and what has gone stale. Two actions follow. Plugins that nobody runs get retired, and plugins get amended where people have identified opportunities for improvement.